A logistics startup runs its route-planning assistant on a fast model because most steps are routine. For the occasional hard decision, the developer built a relay: pause the task, send a summary to a more capable model such as Claude Opus 5.6, and paste the advice back.

The advisor tool on the Claude API matches this pattern. It lets a faster executor model, the one doing the task, consult a higher-intelligence advisor model mid-generation, meaning while the executor is still producing its response. The advisor tool is a server tool, so it runs on Anthropic's infrastructure and the startup's application needs no handler code for the consultation. The developer offers it through the request's `tools` parameter in place of the home-made relay. Server tools can carry usage-based charges on top of input and output tokens.